**Q: What's the CLI command to open my Claude Code project? I can't find it in VS Code either.**

There isn't one, because Projects doesn't run on those surfaces. The terminal CLI, the VS Code extension and the JetBrains plugin all lack it. With a Claude account, you can reach Claude Code projects in three places: on the web at claude.ai/code, in the desktop app, and in the Claude mobile app. The feature is in public beta on Pro, Max, Ultra, Team and Enterprise plans. A session that you start in your terminal or IDE stays outside your projects, but you can bring its work into one.